**Incident review (hypothetical): an uploaded response that never counted**

**Summary.** A team on Enterprise Frontier Safeguards (beta) investigated a Safety Case, Anthropic's request to review a set of messages, and uploaded its response file on day two. The case later closed without a counted response. The team answers through files and doesn't use the Safety Cases API.

**Sequence**

1. A reviewer saved the JSON from Windows PowerShell 5.1 and uploaded it.
2. No error arrived, and the team marked the task as done.
3. A Safety Notice with `kind.type` set to `response_requested` appeared. Triage handled it like a question and emailed the Anthropic account team.
4. Nobody tracked the 7 calendar days, on the assumption that the notice's `respond_by` field would grant extra time.

**Causes**

- *Encoding.* Windows PowerShell 5.1 adds a byte order mark. A response file with that mark is invalid, and Anthropic treats it as no response.
- *Silence read as success.* Anthropic doesn't report an invalid response file. Checking it against the rules is the team's job.
- *Wrong channel.* Notices have three types: `response_requested`, `warning` and `question`. The account team is the route for answering a question, and the answer to `response_requested` is the response file.
- *Wrong clock.* `respond_by` says when Anthropic asks for an answer and can be `null`. It never lengthens the 7 calendar days.

**Action.** This Python check on the raw bytes now runs before each upload:

```python
raw = open(path, "rb").read()
if raw.startswith((b"\xef\xbb\xbf", b"\xff\xfe", b"\xfe\xff")):
    raise ValueError("byte order mark")
```

The upload checklist also confirms plain JSON of at most 256 kB, no key that appears twice, and the bucket's default encryption.